**The beta value `platform-efs-attestation-2026-11-05`**

The value `platform-efs-attestation-2026-11-05` appears in the `anthropic-beta` header, next to `2026-10-21` in the `anthropic-version` header, in example calls to `GET /v1/user_profiles/eligibility_lists/{eligibility_list_id}` on the Claude API. Both headers are optional for this route, as is a third one, `anthropic-workspace-id`, and `anthropic-beta` is typed as an array of AnthropicBeta values. The route belongs to the beta endpoint Get Eligibility List, which only platforms approved by Anthropic for this may call.